A medication-refill reminder app keeps saying "tomorrow at nine" without knowing whose nine o'clock it means. The phone reports its timezone only after the chat opens, so the value can't be written into the agent's definition ahead of time.

With Claude Managed Agents (beta), the developer passes it in as a `system.message` event, which appends system-level context to a session that already exists. In the Python SDK it travels through the same call as any other event:

```python
client.beta.sessions.events.send(
    session.id,
    events=[
        {
            "type": "system.message",
            "content": [
                {
                    "type": "text",
                    "text": "The user's current timezone is America/New_York.",
                },
            ],
        },
    ],
)
```

The first argument is the session ID, and `content` is a list of text items. The timezone then applies to the accompanying turn and all subsequent ones. The session's primary model has to support mid-conversation system messages.